To get a security review in which every finding is independently verified before it is reported, a Claude Code user can run the Claude Security plugin. Its work follows a sequence carried out by a team of agents acting as security researchers: architecture mapping, threat modeling, a hunt through every component, and verification. Anyone who also wants fixes can ask for suggested ones based on the confirmed findings. These come as targeted patch files, and reviewing and applying them is left to the user.